The Cobrowse SDK get-started guide in the Zoom plugin, part of Anthropic's knowledge-work-plugins repository, divides integration of the Zoom Cobrowse SDK into four steps. Step 1 is getting SDK credentials. Step 2 is setting up a token server, which generates JSON Web Tokens (JWTs). Step 3 is integrating the customer SDK into the website. Step 4 is setting up the agent view, through which agents join a session.